An IT administrator at a logistics company has new hires added to the Claude Team plan through automatic provisioning. He notices that an intern who barely uses Claude landed on the higher-capacity level, and he has been correcting such cases by hand.

On Claude Team plans, users provisioned via JIT or SCIM are automatically assigned the highest-available seat type when they are added. With a Premium seat open, the intern received it. Admins and above can manually reassign seat types afterward in Organization settings > Members, using the dropdown under Tier; a move from Premium to Standard takes effect at the next renewal.

To avoid the repeated cleanup, the administrator can enable group mappings with JIT or SCIM. Group mappings provision users directly to a specific seat type, so interns can arrive on Standard seats from the start.